**What each MCP tunnel OAuth method costs**

Tunnel OAuth configuration, which stores OAuth URLs in a Claude Enterprise connector setting, requires a new connector for the tunneled MCP server. Members who were already connected have to connect again. Split metadata, which instead lists a browser hostname and a tunnel hostname in the OAuth metadata documents, has a different price. The `issuer` changes for each application that validates it, and connected members might need to reconnect.